**Response shape of List RBAC Roles**

The List RBAC Roles endpoint of the Claude API (`GET /v1/organizations/rbac_roles`, available only to Claude Enterprise organizations) returns an object with three top-level fields. `data` is an array of RBACRole objects, each describing one role in the organization. `has_more` is a boolean that tells whether further results lie beyond this page. `next_page` is a string or null and holds the cursor for the following page.